Before Claude Code can connect to Asana's V2 MCP server, the user needs a Client ID and a Client Secret, plus a registered redirect address. All three come from an OAuth app that the user creates one time: the Redirect URL `http://localhost:8080/callback` is added exactly as written in the app's **OAuth** settings, and both credentials are copied out afterwards. The place to do this is the Asana developer console, reached at https://app.asana.com/0/my-apps, as the Asana plugin's `/asana-setup` command directs.